A ferry operator's timetable bot builds its reference text in Python at startup. The schedules stay the same all season, but reuse of the prompt is erratic from one server restart to the next.

```python
ports = {"Harbor", "North Pier", "Island Dock"}   # a set
text = json.dumps(schedule) + ", ".join(ports)
```

Claude API prompt caching compares the exact bytes of the prefix, so equal data in a different order counts as a different prompt. Calling `json.dumps(d)` without `sort_keys=True` and iterating a `set` are both non-deterministic serialization, and they break caching silently.

Deterministic output fixes it:

```python
ports = ["Harbor", "Island Dock", "North Pier"]   # fixed order
text = json.dumps(schedule, sort_keys=True) + ", ".join(ports)
```

Sorted keys and an ordered list yield the same bytes whenever the data is the same, so the entry ending at the `cache_control` marker can be read again.